A junior data scientist at a bike-sharing company has trained a dozen variants of a demand model in Domino and noted the results by hand in a spreadsheet. He has lost track of which run was which and wants the recording to happen automatically.

For this, the Domino Data Lab plugin for Claude provides a command:

```
/domino-experiment-setup
```

It sets up MLflow experiment tracking for traditional ML (machine learning), which is the kind of work he does. The command configures two things: unique experiment names and auto-logging. Auto-logging is the part that speaks to his manual note-taking. An agent or LLM application is handled by a different command in the same plugin, `/domino-trace-setup`. The plugin's page is claude.com/marketplace/plugins/dominodatalab, with an "Add to Claude" link.